# Self-check: true or false on MCP tunnels in claude.ai

An MCP tunnel lets a Claude Enterprise organization add a private Model Context Protocol (MCP) server as a custom connector. The tunnel stack is the group of containers that runs in the organization's network. Judge each statement before reading the answer.

**"Any paid claude.ai plan can create a tunnel."**
False. Claude Enterprise is the single plan on which MCP tunnels in claude.ai are available.

**"Once we are on Enterprise, an Owner can start right away."**
False. Access comes first. Anthropic enables tunnels one organization at a time, nobody inside the organization can switch them on in claude.ai, and asking the Anthropic account team is the only route.

**"An Enterprise organization can still be ineligible."**
True. Tunnels are unavailable under some compliance configurations. The HIPAA configuration is a named example and is not presented as the only one.

**"Helm is required to run the stack."**
False. Helm is the method for Kubernetes, while a Linux host uses Docker Compose. Testing a tool call is part of both.

**"A failed `curl` to `abc123.tunnel.anthropic.com` proves the tunnel is broken."**
False. The tunnel domain is reachable for requests from Claude only, so `curl` and browsers are the wrong instruments. Run the test from Claude.

**"A claude.ai tunnel also serves the Messages API."**
False. Using the server from the Messages API or Claude Managed Agents requires a separate MCP tunnel on Claude Platform.